A monthly review of fast mode spending and a debugging session on one slow Claude reply need different tools. For the review, which concerns usage and costs across the entire organization, turn to the Usage and Cost Analytics API. For the single reply, where the question is whether a `speed: "fast"` request ran at `"fast"` or `"standard"` speed, look at that response's `usage.speed` field.